Mei, a biostatistician, pastes Claude's answers into her notes and then redoes every calculation by hand, because she cannot tell how a number was reached. She would like answers that she can verify, and eventually she wants to delegate more than single questions.

The Claude Academy course "AI Fluency for Scientists (beta)" is built around three abilities, and two match her problem directly. One is asking for answers that can be checked, with the code, assumptions and sources shown. Another is handing off a whole workflow and testing whether the result can be trusted. The remaining ability is getting help with the analysis of sensitive data without sharing that data. Mei practices these in short lessons, most of which are hands-on exercises in Claude, over roughly 3 hours in total.